# Comparison: which values reach a Claude Code plugin hook in each form

A Claude Code command hook is in exec form when it sets `args` and in shell form when it doesn't. For a hook that belongs to a plugin, most inputs are the same in both forms, and one differs.

| Value | Exec form | Shell form |
| :- | :- | :- |
| Path placeholders such as `${CLAUDE_PLUGIN_ROOT}` | Supported | Supported |
| `CLAUDE_PROJECT_DIR` environment variable | Readable | Readable |
| `CLAUDE_PLUGIN_ROOT` and `CLAUDE_PLUGIN_DATA` environment variables | Readable by plugin scripts | Readable by plugin scripts |
| `${user_config.*}` plugin option values | Substituted | Error; the hook doesn't run |

The last row matters for older plugins. Before v2.1.207, shell-form plugin hook commands also substituted `${user_config.*}`. A handler like this one now fails with an error:

```json
{
  "type": "command",
  "command": "node \"${CLAUDE_PLUGIN_ROOT}\"/scripts/notify.js ${user_config.webhook_url}"
}
```

There are two repairs. The first keeps shell form and takes the option from the environment, where its name follows the pattern `$CLAUDE_PLUGIN_OPTION_<KEY>`. A `webhook_url` option becomes `$CLAUDE_PLUGIN_OPTION_WEBHOOK_URL`. The second adds `args`, which switches the hook to exec form. There the option value is inserted into `command` and each `args` element as a plain string that no shell parses again:

```json
{
  "type": "command",
  "command": "node",
  "args": ["${CLAUDE_PLUGIN_ROOT}/scripts/notify.js", "${user_config.webhook_url}"]
}
```